**Header dependency bugs reported by zoom-meeting-sdk-windows**

The zoom-meeting-sdk-windows skill of the partner-built Zoom plugin reports three dependency bugs in the C++ headers of the Zoom Meeting SDK for Windows. First, the SDK headers are missing this line:

```cpp
#include <cstdint>
```

Second, `meeting_participants_ctrl_interface.h` doesn't include `meeting_audio_interface.h`. Third, `rawdata_renderer_interface.h` only forward-declares `YUVRawDataI420`. The skill refers readers to its Build Errors Guide, `troubleshooting/build-errors.md`, for these compilation problems.